**Q: We plan to run several self-hosted sessions against one memory store at the same time. What stops their writes from mangling each other?**

A precondition on every upload handles this. The Python SDK's `EnvironmentWorker`, the component that syncs a session's memory directory in the claude-quickstarts docker-memory demo, sends each memory upload with a `content_sha256` precondition. The result depends on which files the sessions touch. When two sessions sharing a memory store write different files, their changes merge cleanly. When they race on the same file, the session that loses the race has its push dropped, and the file is not corrupted. Concurrent writes to one file therefore do not both survive, because the loser's edit is not applied on the server.